Where would a display setting go on an agent? In Claude Managed Agents it has nowhere to go, because agents lack the `thinking` field that holds `display` in a Messages API request. A developer who wants streamed status lines during Claude's reasoning therefore has to call the Messages API, and one who stays on Managed Agents uses session events to track progress. The feature missing from Managed Agents for this reason is thinking titles, in beta on the Messages API alone.